Staring at an empty file, Yuki, a technical writer new to coding agents, knows what she wants her agent to learn, which is how to roll dice. She does not know how the file should begin.

She is writing `SKILL.md`, the file that makes a folder an Agent Skill. A minimal one opens with frontmatter, meaning fields placed between two `---` lines. The `name` field is a short identifier that must match the folder name, and the `description` field tells the agent when to use the skill. The instructions follow in Markdown:

````markdown
---
name: roll-dice
description: Roll dice using a random number generator. Use when asked to roll a die (d6, d20, etc.), roll dice, or generate a random dice roll.
---

To roll a die, use the following command, replacing `<sides>` with the
number of sides on the die:

```bash
echo $((RANDOM % <sides> + 1))
```
````

For VS Code, she saves it as `.agents/skills/roll-dice/SKILL.md` in her project.